**Q: File handling in MCP: anything beyond reading a single resource?**

Two Experimental extension repositories for the Model Context Protocol address this, and they solve different problems. `experimental-ext-filesystems` covers operations on Resources that go past one read, such as listing, search and writes. `experimental-ext-file-uploads` covers moving files between a client and a tool out of band.

Look at the filesystems work if you want to list, search or write Resources, and at the file-uploads work if a client and a tool need to pass a file between them. Both carry the `experimental-ext-` prefix, which puts them at the Experimental stage. Implementers get no guarantees there, since the design may change at any time or be dropped.